An engineer looking for a batch or file that an earlier request to Claude created should first work out where that request ran. In a Claude Console organization, what a request creates stays in the place where the request was run, and each request has just one such place. That place is a workspace. A batch created by a request in one team's workspace, for instance, stays in that team's workspace.